A teammate on an operations desk receives a new branded-deck skill from a colleague and wonders whether he also has to install whatever tool built it. He does not. Skills produced by ppt-template-creator, from Anthropic's anthropics/financial-services repository, are folders with two pieces:

```
[company]-ppt-template/
├── SKILL.md
└── assets/
    └── template.pptx
```

`assets/template.pptx` is the PowerPoint template file itself. `SKILL.md` holds the complete instructions. The generator requires that file to be self-contained, with every instruction embedded, so it needs no reference back to ppt-template-creator, the meta skill (a skill that makes skills) that wrote it. The `[company]` part of the folder name is a placeholder filled in for the firm whose template it wraps.